**Required and optional columns in the TRES Finance transaction upload, compared**

The header row of a TRES Finance bulk transaction upload CSV has 17 columns, lettered A to Q. The tres-upload-tx-header-validation skill in the TRES Finance plugin for Claude Code divides them into sixteen required columns and one optional column, `Fiat Value`.

| | The 16 required columns | `Fiat Value` |
|---|---|---|
| Position | Every column from A to Q except L | Column L |
| Listed in the "Missing required column(s)" error | Yes | No |
| Belongs in the header row | Yes, even if a given cell is empty | Yes, so the template stays aligned |

The required group consists of `Year`, `Month`, `Day`, `Time`, `Organizational Wallet`, `Participating Wallet`, `Network`, `Direction`, `Financial Action`, `Asset Identifier`, `Amount`, `Fiat Currency`, `Transaction Hash`, `Transfer ID`, `Function Name` and `Method ID`. An empty cell under one of these columns is no reason to drop its header, since the skill requires all sixteen names in the header row regardless.

`Fiat Value` sits between `Amount` and `Fiat Currency`. It is the single optional column, and its cells may be left blank. The skill nonetheless tells the author to keep it in the header so that the template's columns line up.

Both groups follow the same naming rules. The headers are display names, the human-readable labels that TRES validates against, and not field keys. They are to be written verbatim in spelling, spacing and title case, and kept in the prescribed A-to-Q order.